To expose an in-house function to an agent in self-hosted Claude Managed Agents (beta) with the Python SDK, decorate it with `@beta_async_tool` and authenticate `AsyncAnthropic` with the environment key. `EnvironmentWorker` normally supplies the standard agent toolset and manages `AgentToolContext` itself. A custom list must be complete, because tools missing from it get no answer from the worker. The list comes from a factory that receives the context, passed as `tools` (`ToolsFunc` in Go).

```python
import asyncio
import contextlib
import os
import signal
from anthropic import AsyncAnthropic, beta_async_tool
from anthropic.lib.environments import EnvironmentWorker
from anthropic.lib.tools.agent_toolset import beta_bash_tool


@beta_async_tool
async def check_stock(sku: str) -> str:
    """Report warehouse stock for a SKU."""
    return f"SKU {sku}: in stock"


async def serve() -> None:
    key = os.environ["ANTHROPIC_ENVIRONMENT_KEY"]
    async with AsyncAnthropic(auth_token=key) as client:
        worker = EnvironmentWorker(
            client,
            environment_id=os.environ["ANTHROPIC_ENVIRONMENT_ID"],
            environment_key=key,
            tools=lambda env: [beta_bash_tool(env), check_stock],
        )
        task = asyncio.create_task(worker.run())
        loop = asyncio.get_running_loop()
        for signum in (signal.SIGINT, signal.SIGTERM):
            loop.add_signal_handler(signum, task.cancel)
        with contextlib.suppress(asyncio.CancelledError):
            await task


asyncio.run(serve())
```